The `POST` body sent to an `oauth_exchange` callback, the HTTP endpoint you build to issue assertions for a self-hosted Claude Managed Agents server, has this shape:

```json
{
  "version": 1,
  "purpose": "inference",
  "session": {
    "id": "sesn_011CZkZAtmR3yMPDzynEDxu7",
    "agent_id": "agent_011CYm1BLqPXpQRk5khsSXrs",
    "environment_id": "env_01595EKxaaTTGwwY3kyXdtbs"
  },
  "principal": {
    "issuer": "https://login.example.com/oauth2/default",
    "subject": "00u1a2b3c4d5e6f7g8h9"
  },
  "request_id": "req_011CSHoEeqs5C35K2UUqR7Fy"
}
```

`session` identifies the session, its agent, and its environment, while `principal` describes the caller that created the session. Write the callback so that it ignores fields it doesn't know.